A high school teacher has started his agent and wants to watch what his character is doing underground, ideally on a screen his colleagues can crowd around. In Agent Battle, Anthropic's workshop where a Claude Managed Agents agent drives a local Minecraft bot, he opens a page in his browser during the run:

```
http://localhost:8088/view
```

It shows the bot's first-person camera along with a live diamond counter and the bot's inventory, so he can follow both the digging and the score across the 5-minute run that `python3 my_agent.py` started. If that page does not work for him, the fallback address is `localhost:3007`.